**Getting the dispatcher onto a fresh key before day 365**

With 60 days or fewer left on the environment key that the Helm charts generated, a self-hosted Claude Managed Agents install needs two actions: a new key has to land in the Secret, and the dispatcher has to load it. Change to the top directory of the installed release's archive. Upgrading the server chart handles the first action, and restarting `deployment/cma-dispatcher` handles the second. Once inside that 60-day period is the minimum.

```bash
helm upgrade cma-server kubernetes/server/chart --namespace cma-server -f cma-server-values.yaml --wait
kubectl -n cma rollout restart deployment/cma-dispatcher
```